**`isolatePeerMachines` in Claude Code**

`isolatePeerMachines` makes Claude Code ask you before Claude messages your sessions on other computers. Claude Code 2.1.361 (January 6, 2027) added an option for it in `/config`. That release also added a way to stop the setting's prompt for the current session.

```
/config
```